Status pills on the Quality Register, the nonconformance dashboard in the Claude for Manufacturing plugin, take their color from the plugin's existing semantic colors. Three are used. `--critical` marks a customer-escape clock that is running or an item that is overdue. `--warn` marks an item that is awaiting approval or blocked. `--good` marks an item that is closed. No new palette is introduced for the dashboard.